**If a user comes back tomorrow and messages the same session, does the agent start from an empty directory? Self-hosted Claude Managed Agents on Kubernetes.**

Not with the chart's defaults. The agent's files in `/workspace` sit on a volume that belongs to the session and is 10 GiB by default. The sandbox pod, where the agent's shell and file tools run, can go away while the volume stays, so tomorrow's message finds the files.

What removes them is freeing the volume. The dispatcher, the component that gives each session its pod, does that after you archive or delete the session, after an error ends it, or under `dispatcher.retentionDays` if you set that value in `cma-values.yaml`. Its default of `0` leaves that age-based cleanup off.